**`anthropic-beta` in a raw `POST /v1/messages` request**

`anthropic-beta` is the header that enables an experimental feature in a raw HTTP call to the Claude API. It appears next to the authorization, version and content type headers:

```http
POST /v1/messages
Authorization: Bearer YOUR_API_KEY
anthropic-version: 2026-10-21
anthropic-beta: BETA_FEATURE_NAME
content-type: application/json
```

`YOUR_API_KEY` stands for the caller's API key, and `BETA_FEATURE_NAME` stands for the exact name of the beta being enabled.